**Case study: an edit succeeded, yet nothing was downloadable**

A developer using Claude's code execution tool asked for debug mode to be switched off in `config.json`, a file in the sandbox container, and expected to download the result. The response showed three calls.

**Call 1, `bash_code_execution`.** Input: `{"command": "ls -la | head -5"}`. The `bash_code_execution_result` listed `data.csv` and `config.json` in `stdout`, with an empty `stderr`, `return_code` 0 for success, and `"content": []`, meaning no files were captured.

**Call 2, `text_editor_code_execution`.** Input: `{"command": "view", "path": "config.json"}`. The result was:

```json
{
  "type": "text_editor_code_execution_view_result",
  "file_type": "text",
  "content": "{\n  \"setting\": \"value\",\n  \"debug\": true\n}",
  "num_lines": 4,
  "start_line": 1,
  "total_lines": 4
}
```

**Call 3, `text_editor_code_execution`.** The `str_replace` command supplied `path`, `old_str` and `new_str`, and returned:

```json
{
  "type": "text_editor_code_execution_str_replace_result",
  "old_start": 3,
  "old_lines": 1,
  "new_start": 3,
  "new_lines": 1,
  "lines": ["-  \"debug\": true", "+  \"debug\": false"]
}
```

The diff in `lines` proves the change: one line starting at line 3 was replaced by one line at the same position.

**Why no download.** A `file_id` is returned only for files at the top level of `$OUTPUT_DIR`, the directory each Bash call receives for sharing files. The edited `config.json` was written elsewhere, so it stayed in the container without being returned.

**Resolution.** The developer reused the container in a second request and asked Claude to copy `config.json` into `$OUTPUT_DIR`. That Bash result's `content` list carried the `file_id` for the Files API download.